Counting tokens for a Claude request on Amazon Bedrock's `bedrock-runtime` endpoint has two conditions. First, the model must be among the select models that support the feature there. Second, the call is made with an AWS SDK and goes to a Bedrock API. The name of that Bedrock API is `CountTokens`.